**Practice question with a model answer: diagnosing a CMEK failure**

*Question.* A Claude Platform workspace is protected by a customer-managed key (CMEK) in Google Cloud KMS, so Anthropic encrypts its data with a key the organization holds. Access came through Enterprise Frontier Safeguards, a beta offering. Messages API calls now return status 503 with the code `cmek_key_unreachable`. A teammate proposes re-enabling the key and discarding the failed calls. Evaluate the proposal.

*Model answer.* The teammate has chosen the remedy for the wrong event. The code `cmek_key_unreachable` means that the key management service holding the key can't be reached. Re-enabling the key, or restoring Anthropic's access to it, is the fix for a key that was revoked or disabled. Here the correct action is to restore access to Google Cloud KMS. Until the service is reachable, and once the key has stopped working, Anthropic has no way to decrypt the data under that key.

Discarding the calls is also unnecessary, because Messages API requests that receive this 503 error can be retried.

*For full marks,* contrast how retries work in the two events:

| Cause | Fix | Failed requests |
| --- | --- | --- |
| Key management service unreachable | Restore access to the service | Messages API: you can retry. Message Batches API: retried for you until the key is available or the batch expires. |
| Key revoked or disabled | Re-enable the key, or restore Anthropic's access to it | Not retried |

*Common error.* Answers lose credit for claiming that batch retries continue indefinitely, since batch expiry ends them.